**Q: I keep running close to my claude.ai limit. My plan is to move to an older Claude model and crank it to max so quality holds up. Good idea?**

Try a different order first: stay on the newer model and lower its effort setting, the control for how thoroughly Claude works before replying. A frontier model at medium or low effort often outperforms an older model at high or maximum effort.

Lower effort also addresses your actual problem, since in Chat and Cowork it uses fewer tokens, the units your limit is measured in. Moving to an older or smaller model reduces capability, whereas reducing effort leaves the newer model's judgment and reasoning intact. This holds often, not always, so compare the results on your own work.